**Two procedures that stand in for the usual connector steps**

Set up OAuth sign-in and Set the Tunnel OAuth configuration are substitute procedures for a Claude Enterprise MCP tunnel. They matter when the OAuth authorization server is inside your network or its source-IP allowlist blocks Anthropic.

| Authorization server | Procedure |
| --- | --- |
| No route on the tunnel | Set up OAuth sign-in |
| A route, no split metadata | Set the **Tunnel OAuth configuration** |

Either one is done in place of the standard steps for adding a custom connector, not alongside them.